Jonas, an office IT administrator, wants to see which staff actually host Zoom calls and when people log in. Matching permissions by endpoint name has misled him: he picked `report:read:meeting` for "Get meeting reports".

In `granular-scopes.md`, the OAuth scope reference of the partner-built Zoom plugin for Claude, that scope belongs to meeting detail reports. Three report endpoints have scopes (permission strings) named after users instead:

```
Get meeting reports
  report:read:user:admin
  report:read:user:master
Get active or inactive host reports
  report:read:list_users:admin
  report:read:list_users:master
Get sign In / sign out activity report
  report:read:user_activities:admin
  report:read:user_activities:master
```

So Jonas replaces `report:read:meeting` with `report:read:user`, adds `report:read:list_users` for the host list, and uses `report:read:user_activities` for logins. Each needs either `:admin` or `:master`, the only forms listed.